**Doesn't a Claude API latency search have to recommend something? It feels wrong to spend the eval budget and propose nothing.**

It can properly end with nothing to change. A measured latency search chooses two results: the fastest eligible configuration that costs no more per task than today, and the fastest eligible one within the cost limit. The baseline, meaning your current setup, runs in every pass, and it can turn out to be both. When that happens, the finding is "no changes recommended".

The report still lists the levers not tried, the configurations not run and the combinations not crossed, each with its expected size and the cost to test it.